**Porting a member-management script from Console to Enterprise**

A script that manages members of a Claude Console organization through the Admin API might authenticate with a Console Admin API key (`sk-ant-admin...`) or with an access token from an `org:admin` sign-in. Pointing similar tooling at a Claude Enterprise organization calls for a change of credential, since those two belong to the Console side. The Enterprise side uses a key made in claude.ai, called an Enterprise Admin API key.